**Model support for `resumption-2026-10-08`**

`resumption-2026-10-08` is the beta header for Resumable Messages, which let a paused assistant turn continue in a later request. The beta covers select models. On the Claude API, support extends to Claude Opus 4.8 and to Claude 5 and later models, while a cloud platform might offer a shorter list. Models released earlier don't reject the request. They accept it, but the only place where they can pause is directly after a server tool call or a server tool result.